**Q: Shared laptop, someone else's Claude session is active, and my user opens the Linked billing approval. Can my redirect URL force the right account?**

No. The approval page for Linked billing (Claude Platform OAuth, in beta) uses the Claude account that is signed in to the browser, and your app has no say in which one that is. Adding the OpenID Connect parameters `login_hint` or `prompt=select_account` doesn't change the account.

The fix is in the user's hands. The page displays which account is signed in and lets the person switch to another. The same applies to the case of someone arriving with a personal account when they meant to use a work account. Telling users to check the displayed account before approving is a reasonable step on your side.